Mirela runs a small catering business and has three things stuck on her desk: a staffing puzzle for wedding season, a proposal she suspects has weak spots, and a spreadsheet of last year's orders that she cannot interpret. What she wants is someone to think out loud with.

Claude fits all three jobs. Claude Academy describes Claude as a thinking partner for big ambitions, and it names three uses that happen in conversation: working through a problem, pressure-testing a draft, and making sense of a dataset. Mirela can describe the staffing puzzle and reason through it back and forth with Claude. She can share the proposal and ask Claude to challenge it. With the order data, she can ask what the numbers show and follow up on whatever remains unclear.